**Tool identity and classification attributes on `agent.tool_execution`**

In the traces that Office agents export to a custom OpenTelemetry collector (Claude Enterprise or direct-provider deployments), each `agent.tool_execution` span describes one tool call with five identifying attributes:

- `tool_name`: the tool identifier, such as `get_cell_ranges`, `execute_office_js` or `edit_slide_xml`
- `tool.id`: a unique ID for this invocation
- `tool.caller`: `server` or `client`
- `tool.owner`: `first_party`, `mcp` or `server`
- `tool.read_write`: `read`, `write` or `read_write`

The first two identify the call, and the last three classify it.